**Telling hook events apart in one callback (Python Agent SDK)**

One hook callback in the Python Agent SDK can work out which event it received by comparing a single string. `"PreToolUse"` means the input is a `PreToolUseHookInput`, `"PostToolUse"` a `PostToolUseHookInput`, `"PostToolUseFailure"` a `PostToolUseFailureHookInput`, `"UserPromptSubmit"` a `UserPromptSubmitHookInput`, and `"Stop"` a `StopHookInput`. Each of those types inherits the shared fields of `BaseHookInput` and adds the `Literal`-typed key that always holds its event name, `hook_event_name`.

```python
def label(hook_input):
    if hook_input["hook_event_name"] == "PreToolUse":
        return hook_input["tool_name"]
    if hook_input["hook_event_name"] == "UserPromptSubmit":
        return hook_input["prompt"]
```